**Judging the value of fast mode**

Fast mode on the Claude API, requested with the `speed` field, costs more dollars for faster output from the same model. Deciding whether it is worth paying for takes three steps. Measure it on your own workload, since seconds depend on the model, the workload, traffic load, time of day and the network. Count what it adds against your cost limit. Then place its results beside what the changes that add no cost achieve on their own.